"Find bugs before you ship them" is the third recommendation in Anthropic's article "Preparing your security program for AI-accelerated offense." It opens with the line "Prevention is always better than cure." Anthropic tells organizations to assume that any bugs reaching production will eventually be found, and it draws a direct consequence: security testing needs to happen well before code gets to production. It follows the article's first two recommendations, on closing the patch gap and on preparing for a much higher volume of vulnerability reports.